# Questions and answers: moving between regular sessions and agent view

Agent view is Claude Code's research preview screen for background sessions, normally opened with `claude agents`.

**Can typing just `claude` take me to agent view?**
Yes. The `/config` menu in a regular session has an option named **Open agents view by default**, and `/config defaultToAgentsView=true` sets it without the menu. Exit that session, and the next `claude` with no arguments shows agent view where a new conversation would have started.

**With that on, how do I get an ordinary conversation?**
Give `claude` a prompt as an argument:

```bash
claude "fix the login test"
```

**Where can I switch it back off?**
The command `/config defaultToAgentsView=false` works in two places. One is a regular session. The other is a session you have attached to from agent view, meaning you entered its full conversation from its row.

**Will that ordinary conversation show up in agent view?**
Not at first. An interactive session open in another terminal gets a row only after you background it, for instance by pressing `←` on an empty prompt or running `/background`.

**Does the color I picked survive backgrounding?**
It does. Whatever you chose with `/color` in a session tints that session's name in agent view, and this includes sessions sent to the background with `←` or `/background`. The tint applies to the name, while the icon at the start of the row shows state.

**My session launched several subagents. Why is there one row?**
Subagents and teammates spawned by a session are not given rows of their own.